# Questions about `deletion_protection` on Claude Tag channels

These answers concern `anthropic_beta_claude_tag_slack_channel`, the Terraform resource for a Slack channel in Claude Tag. The Claude Tag API is a beta for Claude Enterprise organizations only.

**What loss does the argument guard against?**
Destroying the resource takes the channel out of Claude Tag together with its sessions and memory. There is no way to reverse that.

**Which actions does it block?**
Three actions destroy the resource: `terraform destroy`, deleting the resource block, and editing the `slack` argument, which holds Slack's workspace and channel IDs. With `deletion_protection` set to `true`, the plan fails for all three.

**I never set it. Why did my plan fail?**
Protection is on by default, and an imported channel is protected too.

**Can I switch it off in the apply that removes the channel?**
No. The provider takes the value from Terraform state and ignores the one in your configuration, so `deletion_protection = false` must be applied first, and the removal follows in a later apply.

**How does that affect moving to another channel?**
A replacement needs three applies:

1. Set `deletion_protection = false`, and add `enabled = false` if Claude is on in the old channel.
2. Put the new channel's IDs in `slack`.
3. Restore `deletion_protection = true` and set the `enabled` value that the new channel needs.

If step 1 included `enabled = false`, Claude stays off in the new channel from step 2 until step 3.

**Does it prevent me from keeping the channel while dropping it from Terraform?**
It doesn't. A `removed` block keeps the channel, as does running `terraform state rm` before you delete the resource block. Either method also keeps a Bundle target, the resource that attaches a Bundle to a channel or workspace.